A tech lead wants one more Kotlin-to-Java convention enforced automatically in the Anthropic SDK for Java, and she needs a checklist to hand to a teammate.

In the anthropics/anthropic-sdk-java repository, such checks are custom detekt rules in the `anthropic-java-detekt-rules` module. Adding one takes five steps:

1. Write the rule class in `src/main/kotlin/com/anthropic/detekt/YourRule.kt`.
2. Register it, alphabetically, in `AnthropicRuleSetProvider.kt`.
3. Add a default `active: true` entry, alphabetically, in `src/main/resources/config/config.yml`.
4. Enable it under `anthropic:` in `config/detekt/detekt.yml`, with any `excludes`.
5. Add a test in `AnthropicRulesTest.kt`, using `compileAndLintWithContext(env, ...)` if the rule is `@RequiresTypeResolution`.

Once those are done, the teammate regenerates the baselines, the files recording pre-existing violations, and commits the updated `config/detekt/baseline-*.xml` files:

```bash
./scripts/detekt-baseline
```